**We reach Claude through Microsoft Foundry, and a sister team is on Google Cloud. Can both of us let Claude call tools from its own code, or is that only on Anthropic's direct API?**

Both teams can, on the offerings listed here. The feature is called programmatic tool calling, and its status is stable on four platforms:

- Claude API
- Claude Platform on AWS
- Claude Models on Google Cloud (Anthropic managed)
- Microsoft Foundry (hosted on Anthropic)

Pay attention to the qualifiers: the Foundry entry is the one hosted on Anthropic, and the Google Cloud entry is the Anthropic-managed one. You also need a supported model and the code execution tool at version `code_execution_20260120` or later.